Credentials are out of reach for an agent-written workflow script on a self-hosted Claude Managed Agents server, but that limit doesn't carry over to the agents it launches. The interpreter blocks only the script, including from the network. An agent defined in the script works with the same tools, credentials and permission policies as the session's agent. In dynamic workflows (beta), the started agents are threads of that same session.